A support lead at a software company is designing a small table for everyone in the firm's Anthropic organization, and she has to decide on columns before a developer writes the import. She needs to know which details are available per person.

The Claude Compliance API's List organization users endpoint, `GET /v1/compliance/organizations/{org_uuid}/users`, returns five fields for each member in its `data` array:

```json
{
  "id": "user_01WxYzAbCdEfGhJkMnPqRsTu",
  "created_at": "2025-03-12T18:22:41.123456Z",
  "email": "jane.doe@example.com",
  "full_name": "Jane Doe",
  "organization_role": "admin"
}
```

`id` is the user identifier, a tagged ID like the one shown. `created_at` is the timestamp of the user account's creation. `email` holds the user's current email address, and `full_name` holds the current full name. `organization_role` gives the built-in role within the organization, separate from any custom RBAC (role-based access control) roles. Five columns cover the whole object.